A developer who wants to propose a change to the documentation for `@anthropic-ai/sdk` is asked to open an issue. That instruction comes from the CONTRIBUTING.md file of anthropics/anthropic-sdk-typescript, the GitHub repository of the Anthropic SDK for TypeScript. The pages being discussed live on the web, at the address platform.claude.com/docs/en/api/sdks/typescript.